HTML artifacts and PDFs are two formats in which Claude can produce the same content, such as a digitized recipe card. An HTML artifact suits digital sharing: the user requests it, shares it and sends the link to others. Whether and how an artifact can be shared depends on the user's Claude plan. A PDF is the format to request when the content needs to be printed or downloaded.